A solar installer's quoting agent can request roof measurements from a function on the company's server. In testing, the developer approves a request, checks the server log and finds that the function was never called.

Approval only grants permission. In Claude Managed Agents (beta header `managed-agents-2026-04-01`), a custom tool is run by the client once the agent's call is allowed. A paused `agent.custom_tool_use` event therefore takes three steps when the answer is yes. First, the client posts a `user.tool_confirmation` with that event's `id` as `tool_use_id` and `result` set to `allow`. Second, the client executes the measurement function itself. Third, it posts the output to `/v1/sessions/$SESSION_ID/events` as a `user.custom_tool_result`:

```json
{"events": [{
  "type": "user.custom_tool_result",
  "custom_tool_use_id": "sevt_abc123",
  "content": [{"type": "text", "text": "South roof face: 42 square metres."}]
}]}
```

The test stopped after the first step, so the remaining two need to be added to the client.